A physiotherapist with a two-room clinic notices that his practice rarely appears when he searches Google for his own services. Between appointments he has little time, and a long list of technical faults would not help him decide where to begin.

The Website SEO Audit plugin, made by Pagespool and listed in the Claude marketplace, is aimed at this problem. According to its listing, it helps users find out what keeps their website from showing up well on Google. The listing describes three things Claude does: it checks the site page by page, it tells the user the one thing to fix first, and it writes new titles and descriptions that the user can paste in. For the physiotherapist, that means one priority to start on and replacement text ready to copy into his pages.